**I run legal ops at a small company, I'm not admitted to practice, and we need a board consent. If I tell the `/written-consent` skill that no attorney has seen it, do I get anything useful to take to one?**

You get a brief. When a non-lawyer answers no, the `/written-consent` skill in the corporate-legal plugin of Anthropic's claude-for-legal repository supplies a five-part brief to bring to an attorney:

1. What the action is, meaning the resolution.
2. What the analysis found on state-law notice, the signature threshold and any flagged conflicts.
3. Open questions, covering anything flagged for attorney verification.
4. What could go wrong.
5. What to ask the attorney.